**Choosing the document name shown in citations**

The name that identifies a document in Claude's citations is picked by the developer at request time. If references to a plain text article should read "earth article", that string goes on the document block, as in this Python code for Claude on Google Cloud's Vertex AI:

```python
{
    "type": "document",
    "source": {
        "type": "text",
        "media_type": "text/plain",
        "data": article_text,
    },
    "title": "earth article",
    "citations": { "enabled": True }
}
```

The field holding the name is `title`.